**Q: I inherited a TypeScript repo and grep turned up the string `files-api-2025-04-14`. What is it, and should it stay?**

That string is the beta header that code sent while the Claude Files API was in beta. The Files API is the feature for uploading a file once and referencing it by `file_id` in Messages API requests. It is out of beta now, so current code drops the header and calls `client.files` with no beta header at all. That requires TypeScript SDK 0.119.0 or later, so check your installed version first.

Watch one behavior as you remove it. With the old header, `expires_at` comes back only for files that have an expiry. Without the header, files with no expiry return `expires_at` as `null`.